Insight, judgment and care are human contributions that cannot be replaced, and the particular talents, experiences and perspectives of each individual keep their unique value. Students meet this position in the lesson "Being the human in the loop," which is about steering AI interactions as the decision-maker. It is the fifth lesson of Claude Academy's AI Fluency for Students course.